A data protection officer has finished onboarding with Anthropic's privacy-legal plugin from the claude-for-legal repository and would like some real work to start on rather than a demonstration.

The plugin's cold-start-interview skill tells Claude to propose first tasks once the practice profile is written. There are three, and the last is conditional:

- Diffing the privacy policy against the company's actual data collection, on the grounds that "Sometimes those drift."
- Taking a crack at a customer DPA (data processing agreement), if one is in the queue.
- Building a response template for DSARs (data subject access requests) from the team's systems list, offered only if DSAR volume is high.

The systems list is the practice profile's record of every place user data lives, such as the production database, analytics, support tickets and backups.